**A search tool that fires when nobody needs it**

Suppose an assistant on Claude Opus 4.6 or Claude Opus 4.5 reaches for its search tool on questions that don't call for it. The system prompt is worth inspecting: a line like "CRITICAL: You MUST use this tool when..." may date from a model that needed the push. These two Opus models are more responsive to system prompts than their predecessors, so softening the line to "Use this tool when..." is the remedy. The problem, which can affect skills as well as tools, is called overtriggering.